A Go programmer is curious about which library sits underneath Anthropic's terminal tool. He also wants to try the tool with another version of that library to see whether a problem he noticed goes away.

The tool is `ant`, the official CLI for the Claude Platform, kept in the GitHub repository anthropics/anthropic-cli. It is built on the Anthropic Go SDK, found at github.com/anthropics/anthropic-sdk-go.

To swap in a different version of that SDK, the repository offers the `./scripts/link` script, which links the CLI against the version that he chooses. The contributing guide shows it pointed at either a repository version or a local copy:

```sh
$ ./scripts/link github.com/org/repo@version
$ ./scripts/link ../path/to/anthropic-go
```